Prompt caching in a Message Batch, a set of Claude Messages requests submitted through the Message Batches API, yields the most hits when three practices are followed:

1. Put the same `cache_control` blocks, the markers for cacheable content, in every request of the batch.
2. Keep requests arriving steadily, because a cache entry expires after a 5-minute lifetime.
3. Design the requests so that they have as much cached content in common as possible.

These steps raise the likelihood of hits, which remain best-effort in batches.